Setting a thinking budget by hand with `budget_tokens` is called extended thinking, and it belongs to earlier Claude models. When the model instead chooses its own amount of thinking, as Claude Sonnet 5.5 and Claude Sonnet 5.6 do, the mode is adaptive thinking. A developer who wants to adjust depth of thinking, latency and cost for a given workload in that mode does so through the effort parameter.